Two opposite experiences with Claude Opus point to two different models. When the toughest projects remain unsatisfactory even after the effort level, which controls how hard the model works, has been raised, it is time to run the identical task on Fable and set the outputs side by side. Fable access varies by plan, and some plans use usage credits for it. When Opus instead gets through every request with ease, Sonnet may suit that person's work as well.